**Claude Desktop admin controls: workspace folder limits**

The Claude Desktop admin controls, found in Organization settings, let an organization's Owners limit which workspace folders people can use with Claude. Anthropic announced the folder limit in the claude.com changelog, together with the ability to set the most-used Desktop settings. Managing Desktop settings is in beta, and it is available on Claude Enterprise.